To avoid gaps, a developer at a garden-center chain writes a service's name into the user ID slot whenever no human caused an event. Searches for staff activity now return services too.

Anthropic's mapping of Security posture activities from the Compliance API to the Open Cybersecurity Schema Framework (OCSF) 1.6.0 keeps the two kinds of actor apart, based on `actor.type`:

| Actor type | Activity field | OCSF attribute |
| --- | --- | --- |
| `user_actor` only | `actor.user_id` | `actor.user.uid` |
| `user_actor` only | `actor.email_address` | `actor.user.email_addr` |
| `user_actor` only | `actor.ip_address` | `src_endpoint.ip` |
| `user_actor` only | `actor.user_agent` | `http_request.user_agent` |
| `system_actor` only | `actor.service` | `actor.app_name` |

The service name therefore belongs in `actor.app_name`, and the four user attributes stay out of `system_actor` events. If you validate against OCSF 1.9.0, note that it deprecates `actor.app_name` in favor of `actor.application`.